**Calendar of data changes for Claude Enterprise Analytics API charts**

Three dates in late 2026 change what the Claude Enterprise Analytics API reports. The last two concern Cowork cloud sessions, which are Cowork sessions hosted in Anthropic-managed environments rather than on the user's own machine.

**November 1, 2026 (UTC).** Cost and usage reports grouped by `model` include rows with no model, such as code execution and some flat fees. They show `model: null` and possibly `context_window: null`. Before this date, some show `model: "no-model"`. Map both to a single series.

**November 9, 2026.** In user activity, `connectors_used_count` counts successful connector calls made in cloud sessions, in both `cowork_metrics` and `chat_cowork_unified_metrics.sessions`. Earlier dates are missing most of those calls and aren't restated. An organization with cloud sessions sees a step up even when behavior is unchanged, so totals on either side aren't comparable. The newest available day can also read low until the following day's data comes in.

**December 14, 2026.** Dates before this one omit most cloud-session connector use from three fields: `distinct_connectors_used_count` in the same two user activity objects, and `distinct_user_count` and `unclassified_call_count` for each connector in connector usage. A user can therefore show connector calls and zero distinct connectors on one day. History isn't restated here either. The three fields can climb on December 14 without added use, while `read_call_count` and `write_call_count` can drop because some calls shift into `unclassified_call_count`. Don't compare totals across this date.

**No date.** One gap has no cutoff. In connector usage, `distinct_session_connector_used_count`, found in `cowork_metrics` and `chat_cowork_unified_metrics.sessions`, can miss many cloud sessions on any day.